**Is there any place that tells me how many sessions a forced sign-out actually ended? Claude Enterprise, Admin API.**

The Activity Feed does, provided your organization has the Compliance API. A sign-out-everywhere request sent through the Admin API (in beta) shows up there as `org_user_trusted_devices_revoked`, together with counts of the sessions and the trusted devices it ended. Trusted devices are the browsers, computers or phones the person registered for sensitive actions.

The feed also captures interrupted requests. When a sign-out stops partway, its Activity Feed entry has `completed` set to `false`, and no matching record is written to the audit log. Check that field before you treat the counts as the result of a finished sign-out.